The founder of an appliance-repair helpline is building a cost spreadsheet. Every question includes the same service manual, and she needs to know what saving that manual for reuse costs and what reusing it costs.

Prompt caching on the Claude API has its own rates, all relative to the model's base input token price. Writing tokens to the cache with the 5-minute lifetime costs 25 percent more than base input. Writing them with the 1-hour lifetime costs 2x base input. Reading them back, known as a cache hit, costs a fraction of base input.

The read fraction is a multiplier set for each model, so no single figure holds for all of them. Her spreadsheet needs separate rows for 5-minute writes, 1-hour writes and reads, with the read rate filled in for the specific model she calls.